Imagine a Claude Enterprise MCP tunnel deployed on two Docker Compose hosts. After a test tool call, only the first host's proxy log has a fresh entry. Repeat the call and read the log on both hosts until the second also records one. The same rule covers several clusters, unless the procedure you are following names a specific install to test. The entry to look for is a new `request completed` line in `mcp-proxy`.